Why would a bill show charges for a Claude model that your code never named in `model`? If the SDK resent a refused Messages API request, every such attempt was an independent request, priced by the model that received it, not by the one you first asked for. On top of that, the refused attempt can sometimes be charged too. These retries come from client-side fallback, the beta SDK middleware configured with your list of fallback models.